**Gluing scripts around a music school's scheduling agent**

At a music school, Claude clicks through a desktop scheduling program to export lesson lists. Everything else is glued on by hand: a script unzips the export, another patches a config file, and a third checks room availability in the school's database.

Claude can be given tools for those steps in the request that already declares computer use. Additional tools go into the same `tools` array as the `{"type": "computer_toolset_20260801"}` entry. The bash tool suits the unzipping, the text editor tool suits the config file, and a custom tool definition can wrap the room lookup. All three are added the same way.

When the calls come back, `"toolset_name": "computer"` marks the desktop actions. Dispatch on `toolset_name` and `name` together, because a custom tool may have the same name as a member.